Months ago, a sales-operations administrator saved an entry so that her account executives could get Salesforce's plugin in Claude Desktop. The company uses a third-party (3P) deployment. She now wants the team on the version that Salesforce has released generally, and she is considering rebuilding the setup by hand.

One edit covers it. Claude Desktop v19.28495.1 (2026-12-15) changed the Salesforce marketplace preset for 3P deployments so that it pointed to Salesforce's generally available plugin. The release told administrators who had saved an entry earlier to update the value in that entry themselves:

- Old value: `claude-prod`
- New value: `claude-prod-ga`

She opens the saved Salesforce marketplace entry, finds `claude-prod`, and replaces it with `claude-prod-ga`.